One step of a library cataloging tool gets a validated JSON record back from Claude. Another step has Claude call `shelve_book` with arguments held to a schema. The developer knows the data handling terms for the first step and is hunting for a separate set for the second.

The same terms cover both. The first step uses structured outputs, which produce validated JSON responses. The second uses strict tool use, enabled by `strict: true` on a tool definition. On Claude Platform, the two features run through one grammar pipeline, and the structured outputs terms extend to strict tools for that reason.

Under zero data retention, only the JSON schema is cached, for up to 24 hours since last use, and prompts and outputs are not stored. For `shelve_book`, the cached item is its `input_schema`. Eligibility is qualified, with restrictions for Covered Models.